**platform.claude.com/data-controls/retention**

https://platform.claude.com/data-controls/retention is the address of the Data retention page in the Claude Console. For an AWS KMS key policy limited to particular workspaces, it supplies each workspace's **Compartment ID**, displayed under **Encryption key**. A dropdown menu at the top chooses the workspace being viewed, so select the intended one before copying. The copied value is what the key policy lists to allow that workspace to use the customer-managed encryption key (CMEK).